With prompt caching on, a Claude API request's input is billed in three groups. Tokens stored into the cache cost roughly 1.25x, tokens pulled back out of it get a discount whose size depends on the model, and tokens that were not cached pay the full rate. In the Python SDK, `response.usage` reports these groups as `cache_creation_input_tokens`, `cache_read_input_tokens` and `input_tokens`, in that order, so printing them confirms whether caching is working.

```python
response = client.messages.create(
    model="claude-opus-5-6",
    max_tokens=16000,
    cache_control={"type": "ephemeral"},
    system="You are an expert on this large document...",
    messages=[{"role": "user", "content": "List the main topics"}]
)
print(response.usage.cache_creation_input_tokens,
      response.usage.cache_read_input_tokens,
      response.usage.input_tokens)
```